Helen, an analyst at a wealth management firm, has a quarter of an hour before her next call and two questions about Claude. She is unsure which Claude model to pick for her desk work, and she wants a quick picture of Claude in her own industry.

Two Claude Academy tutorials match those questions, and together they take 11 minutes. "Choosing a Claude model for knowledge workers" is a 7-minute tutorial and addresses her first question, since an analyst's work is knowledge work. "Claude for financial services overview" is a 4-minute tutorial and speaks to the second. Helen will find both titles in the "Learn more" list on Claude Academy's Claude page, where each entry shows its running time.